**Our watchdog cancels a Claude stream when no new thinking title shows up for a while. Is silence there a sign that the request hung?**

A pause in titles is not evidence of a stall, so that watchdog can cancel healthy requests. Thinking titles are the beta status lines you get from the Claude Messages API by streaming with `thinking.display` set to `"titles"` and the `thinking-display-titles-2026-12-01` header. They can stop before the reasoning ends, which means Claude may still be thinking after the last title has arrived.

If the concern is that users see a frozen status line during that stretch, add an estimated token count to the same stream. It lets your interface keep showing progress once titles have gone quiet.